**Q: Our Zoom SDK bill keeps creeping up. What does the Zoom plugin for Claude suggest for keeping usage costs under control?**

The plugin's Minutes Calculation for Billing guide gives four cost-optimization practices for Zoom SDK usage:

1. Monitor daily usage, and set up alerts for unusual spikes.
2. Track usage by use case, so you can identify which features consume the most minutes.
3. Optimize session duration by encouraging efficient meetings.
4. Review participant patterns to identify inactive participants.

The guide's billing models give these practices their context. It says the Video SDK bills participant-minutes, the sum of each participant's session duration, while the Meeting SDK bills host minutes, based on meeting duration rather than participant count.